Which exceptions from a streaming Claude tool loop in TypeScript deserve another try? Two do: a connection lost in the middle of the stream, and tool input whose JSON the SDK could not parse. For the unparseable input, the `tool_use` block never completed, so no `tool_use_id` exists to answer with an `is_error` result, and the beta tool runner's turn has to be re-issued. API errors are passed up to the caller. The class that marks them in `@anthropic-ai/sdk` is `Anthropic.APIError`, and neither retryable failure is an instance of it.

```typescript
if (err instanceof Anthropic.APIError) throw err; // otherwise re-issue, with a cap
```